An engineer at a small biotech company has to pick a language model for a research assistant she is building. Before running her own tests, she looks for a scientific team that compared models and explained its choice.

The team behind Biomni, a biomedical AI agent created by Stanford researchers, chose Claude after extensive evaluation of AI models, according to Anthropic's case study. Huang of the Biomni team summarized the outcome: "Claude demonstrated the best performance across our benchmarks, particularly in scientific and biological knowledge, coding ability, and agentic workflows." Agentic workflows are multi-step tasks that a model carries out as an agent. The judgment is the Biomni team's, based on its own benchmarks, and the case study does not name the Claude version that was tested.